Suppose you want open PRs reviewed every morning, dependencies audited once a week, or CI failures checked overnight, all automatically. In Claude Code, the deciding question is where that recurring work should happen. Work that belongs in the cloud goes to a cloud scheduled task. Work that belongs on your own computer goes to a desktop scheduled task. A job for your CI pipeline is set up with GitHub Actions, and a job for the CLI session you have open right now uses `/loop`. Those four are the recurring-task options to choose among.